**Where does the `.await?` go when uploading from a path?**

*I tried chaining `.content_type(...)` straight onto `Upload::from_path("invoice.pdf")` in the Anthropic Rust SDK, like a normal builder. What am I getting wrong about sending a local file to Claude's Files API?*

`Upload::from_path` is async and can fail, so you have to resolve it with `.await?` before you have an `Upload` to call `content_type()` on. After that, hand the value to `client.files().upload(...)`, which is awaited in the same way:

```rust
use anthropic::Upload;

let upload = Upload::from_path("invoice.pdf").await?.content_type("application/pdf");
let file = client.files().upload(upload).await?;
```

The first statement builds the `anthropic::Upload` from the file on disk and labels it as a PDF. The second sends it to the Files API and returns `file`, whose `id` you can use in later messages.